A data clerk finds `451` in one spreadsheet and suspects the zeros in front were dropped, so he considers padding the whole column. The Claude for Manufacturing plugin's `data-consolidate` skill treats that as a riskier step. Its normalization ladder has five ordered cleanup rungs. Rungs 1, 2 and 3 (whitespace, case and punctuation) are safe to propose as automatic. Rungs 4 and 5, restoring lost leading zeros and stripping a revision suffix, change meaning, so each always carries its own proposal, because an assumed zero or a stripped revision can be wrong. On rung 4, `451` matches `00451` only if a zero-padded variant exists on the other side. The skill's join-keys reference tells Claude: "Test for it; do not pad blindly."